**Q: How does the policy-diff skill in Anthropic's claude-for-legal repo figure out which of our policies a new rule touches?**

A: `policy-diff`, part of the regulatory-legal plugin, tells Claude to take each requirement it has extracted from the regulation and ask which policy in your indexed library is closest. The match falls into one of three categories. A direct hit means the policy explicitly covers the topic. An indirect hit means the policy covers a related topic and the requirement is a new sub-issue of it. No match means that no policy addresses the requirement at all, and in that case the gap itself is recorded as "policy doesn't exist". The index of policies comes from `~/.claude/plugins/config/claude-for-legal/regulatory-legal/CLAUDE.md`.